Connections in Claude Code can fail when they depend on a custom CA certificate that was skipped during loading, though a skipped certificate that is also present in the CA certificate store keeps working. A partial load produces `Claude Code used only the certificates that it could read in full from the NODE_EXTRA_CA_CERTS file`. A file with nothing readable produces `Claude Code ignored all of the NODE_EXTRA_CA_CERTS file: it holds no certificate that Claude Code can read`. Read the complete warning for repair instructions. Both messages concern the certificate file whose path is set in `NODE_EXTRA_CA_CERTS`.